**Planning note: how long a kept `temperature` setting lasts on the Claude API**

The `anthropic` Python SDK 1.x removed `temperature`, `top_p` and `top_k` from its method signatures, yet code that depends on one can still send it through `extra_body={"temperature": 0.2}`, a dict merged into the request JSON. Two events end that arrangement.

**The API version changes.** SDK 1.x sends API version `2023-06-01`, where the three parameters exist and each model determines whether it honours them. SDK 2.x sends `2026-10-21`, which refuses them for all models. The workaround is valid only while requests carry `2023-06-01`.

**The model retires.** On `2023-06-01`, Claude Opus 4.6, Sonnet 4.6 and Haiku 4.5 accept the parameters. Claude Opus 4.5 does too, with a known end date: it retires on 2027-01-22. On Amazon Bedrock and Google Cloud Vertex AI the dates are set by each platform, and the older Claude models they still serve accept the parameters, subject to the same `2026-10-21` rejection. Once a platform retires the pinned model, the call needs a new model before anything else, and the new model's rules decide the fate of the setting.

Retirement cannot be undone from the client side. Old Text Completions code usually pins `claude-2.x` or `claude-instant-*`, and those models answer with a 404 on SDK 0.x and 1.x alike.

A short inventory makes both events easy to plan for. For each call that keeps a sampling setting, record the platform, the pinned model, the API version and the reason the code needs the value.